**Whoa, a deployment I listed has a budget amount of "2500" USD. Is that really a $2,500 limit?**

No, it is $25. A Managed Agents budget states its amount in cents, written as a string. The example response for the Claude API's List Deployments endpoint (`GET /v1/deployments`, Managed Agents beta) has the same value in the deployment's `budget` field:

```json
"budget": {
  "max_list_cost": {
    "amount": "2500",
    "currency": "USD"
  },
  "type": "limit"
}
```

The budget's `type` is `"limit"`, and `max_list_cost` holds the `amount` and `currency`. To display dollars, parse the string and divide by 100, so "2500" becomes $25 and "500" becomes $5.